At most one retry is left when a Claude refusal offers nothing to redeem: the original messages, sent to the fallback model at the normal price. Even that retry is withheld if the refused content includes `server_tool_use` or `mcp_tool_use` blocks, because it would run the server tools again, and then no retry is sent at all. The recovery pattern for fallback credit, a Claude Platform beta enabled by `fallback-credit-2026-07-01`, behaves this way whenever the refusal's `stop_details` has no `fallback_credit_token`.